The day a preserved-thinking fix ships can be the day live Claude conversations break. Code rewritten to only append to history may also send a different prompt or tool list, and conversations in flight experience that difference as a change. Safety changes still have to reach those conversations, as do deletions of secrets, injected text or personal data. Everything else waits: only newly started conversations receive the release's new `system` and `tools`.